The Token Counting API and the Messages API both had their maximum request size raised on October 28, 2026. The cap went from 32 MB to 128 MB. Anthropic announced the increase for the first-party Claude API and did not name other platforms in that announcement, so the 128 MB figure is tied to the first-party API.